At a shipping insurer, Martin hosts a service that signs developers in with corporate SSO and routes their Claude Code requests to the company's cloud provider. He wants only the engineering department to get in, and his first idea is to add an organization ID to the login settings.

That won't limit access. His service is the Claude apps gateway, and Claude Code selects its sign-in through this managed setting:

```json
{
  "forceLoginMethod": "gateway"
}
```

The value selects gateway sign-in rather than restricting it. Gateway sign-in doesn't authenticate against an Anthropic organization, so `forceLoginOrgUUID` doesn't apply. Martin restricts access in the gateway's identity provider instead.

Placement matters too. He deploys the login setting through device management tooling and keeps both `forceLoginMethod` and `forceLoginOrgUUID` out of the settings the gateway serves.